# Design note: routing Claude Compliance API activities to internal teams

Our router reads `GET /v1/compliance/activities` from the Claude Compliance API and forwards selected records to the teams that own them. Routing uses the record's activity type first and the actor second.

**Developer tooling queue.** This team manages Claude Code budgets. It receives `workspace_member_spend_limit_created` and `workspace_member_spend_limit_deleted`, each of which may concern one member's limit or the workspace default. It also receives `workspace_member_spend_limit_updated`, which reports a changed amount on a per-member limit.

**Platform billing queue.** Names without `member` refer to workspace-level API spend limits. `workspace_spend_limit_created` and `workspace_spend_limit_deleted` mark such a limit being added or removed, and `workspace_spend_limit_updated` marks a new amount. We send `workspace_spend_limit_alert_emails_updated` here as well, since it means the recipients of a workspace's spend limit alerts were edited.

**Organization admin queue.** `verification_program_role_invite_sent` goes to the admins. It shows that someone was emailed an invitation to hold a role in the organization's verification program.

**Infrastructure identity queue.** Records such as `abuse_decision_received` contain an `actor` object, and two external actor types are copied to this team. We match the full type string because the names are close:

- `federated_identity_actor` is a federated external workload that presented a verified OIDC token. We display the JWT's verified `issuer` and `subject`, and `audience` when present.
- `federated_actor` is an outside identity with no Anthropic-provisioned account or service account, asserted by a cloud-provider gateway or by a customer-registered federation issuer. We display its `provider`, which is AWS, Azure, GCP or OIDC.